Walking through a file list that spans several pages on the Claude API's beta Files API is a loop: request a page, read the cursor in the response, and pass that cursor to the next request, stopping once the cursor comes back null. The cursor is an opaque string that begins with `page_`. On List Files (`GET /v1/files`), the response field that holds it is `next_page`, and the optional query parameter that accepts it is `page`, which cannot be used together with `ids[]`.